Almost every engineer at a manufacturing company shows up as a Claude Enterprise user, yet their manager says they barely touch it during real design work. The admin wants a number that separates occasional use from real reliance. In Claude Enterprise analytics, chats per active member does that. It is a depth signal, the kind that measures how much members rely on Claude, and it shows that reliance for each active member. When it is low, the admin looks at fit: do this group's surfaces (the places where they use Claude) and connectors (the links that let Claude act inside the organization's tools) match their workflows? She asks the engineering manager where the daily work takes place and compares the answer with what the group has been given, without turning the number into a target.